**`anthropic.messages.count_tokens` (OpenTelemetry span)**

`anthropic.messages.count_tokens` is the OpenTelemetry span for `POST /v1/messages/count_tokens` requests, the call that counts tokens. Both the Anthropic SDK and the Claude API emit a span with this name. Its kind and its parent follow the same rules as `anthropic.messages.create`. The span from the SDK has one child, which is the API's span for the same request, while the API's span has no children of its own.